After a subagent has been switched from a handoff to a tool that the main agent calls, some of the old setup may still be in use, either by the new tool or by a different subagent. Those pieces are left alone, and deletion is limited to whatever served the old handoff and nothing else. No removal happens before the person has agreed to keep the change. This is how step 4 of the skill in Anthropic's single-agent-loop-kit handles the "Holds" outcome, where the eval supports the tool version and keeping it is recommended.